Lucía is debugging a customer-support agent. Traces arrive in her team's collector, but she cannot see what the model was asked, what it answered, or what its tools returned.

What the exported spans contain is set by `traces.content_mode` on the `anthropic_telemetry_destination` resource of the Anthropic Terraform provider. The setting takes "metadata_only" or "content", and it defaults to `metadata_only` on create, so a destination created without it does not include that material. The `content` mode adds model prompts, responses, and tool inputs and outputs:

```terraform
resource "anthropic_telemetry_destination" "example_telemetry_destination" {
  endpoint_url = "https://gateway.example.com"
  workspaces   = { all = {} }
  traces       = { content_mode = "content" }
}
```

On update, `null` sets `metadata_only`. In Terraform, though, removing the line from the configuration keeps the current value, so when Lucía finishes debugging she must write `content_mode = "metadata_only"` explicitly.